"Request not authenticated" is a 404 case in the Claude Compliance API, not a 401, on most endpoints. It covers a request with no API key and a request whose key is of a type the API does not accept, such as a Developer API key (`sk-ant-api03-...`). The response is `not_found_error` with the message `Not found`, the same as for a path that does not exist, and list calls such as `GET /v1/compliance/activities` return it too. Only the organization settings endpoint and the Security posture endpoint answer these requests with 401 `authentication_error`.